"I saved the new settings and brought the stack up again, so why does it act exactly as before?" asks a support-tools engineer who has just added a destination for Claude to reach.

He ran `docker compose up -d` on the MCP tunnel built by `/create-docker-mcp-tunnel`, from the mcp-tunnels plugin in anthropics/claude-plugins-official. Two things explain the result. First, mcp-proxy, the Anthropic proxy that routes tunnel traffic by hostname, does not hot-reload its `config.yaml`; the only thing it reloads is `tls.cert_file`, the server certificate. Second, `up -d` alone does not recreate the container when only a file's contents have changed.

Config changes therefore always need an explicit restart:

```bash
docker compose restart mcp-proxy
```

At startup the proxy logs one `route configured` line per route, which he can check in `docker compose logs mcp-proxy`.